Two employees at different companies ask their help desks why Claude won't answer in Slack. Nadia says that typing `@Claude` brings up no matching app. Ben says his mention sends fine, and then nothing comes back.

Both are trying to use Claude Tag, which is Claude working in a Slack workspace, and their problems need different admins.

In Nadia's case, the suggestion list doesn't show **Claude** with an **APP** badge. The Claude app isn't installed in her workspace, so she should ask her Slack admin to install it and send them the installation guide.

In Ben's case, the mention sends but Claude doesn't reply, which means setup isn't finished for that channel. He should ask his Claude organization admin to enable Claude Tag for the channel, sending the setup guide along with the channel name.